**Beta tool fields: `strict` and `defer_loading`**

`strict` and `defer_loading` are examples of tool schema fields that Claude Code pairs with tool-related beta headers. When an LLM gateway lets the request body through but drops the matching header, the response is a `400` that names the tool schema field it did not recognize. The gateway can forward both the header and the field, or developers can set the following variable:

```bash
export CLAUDE_CODE_DISABLE_EXPERIMENTAL_BETAS=1
```